**Where does a Binder Gauntlet session write files, and what does it touch on a cluster?**

According to the Binder Gauntlet guide, Claude writes every output file to your working folder or work volume and writes nothing back to Anthropic's anthropics/life-sciences repository, where the skill is published. On a cluster, the session creates objects only in the namespace you name. It labels everything it creates so that it can remove only those objects, and the guide points to `cluster/README.md` for this. The machine or image, the weights, the volume and the jobs all remain yours.